**Q: My days are chopped up between experiments. Is AI Fluency for Scientists a series of long lectures that I'd have to block out an afternoon for?**

The lessons are short. Each one in the Claude Academy course AI Fluency for Scientists (beta) takes between 2 and 7 minutes, and the 40 lessons add up to about 3 hours. Most of them are hands-on exercises that you carry out in Claude. Lesson 39, for example, takes 3 minutes: you ask Claude for options in your course chat, refine one rule for your benchmark, and have Claude save it. Have Claude open when you sit down to a lesson, since most will ask you to use it.